**Livestorm in the Claude marketplace**

Livestorm has a plugin listing in the Claude marketplace at claude.com/marketplace/plugins/livestorm. Its tagline is "Manage and analyze your webinars from Claude", and the listing says that the plugin lets a user manage Livestorm events, sessions and attendees directly from Claude. The two verbs in the tagline, manage and analyze, match the two kinds of work that the description covers.

Managing is the work of running webinars. According to the listing, a user can create events and update them, register participants and segment them, and monitor engagement, all from Claude.

Analyzing concerns sessions that already ran. For those, the plugin can pull three kinds of data: attendance, chat and contact data. The listing gives two purposes for this retrieval. One is to measure the impact of an event, and the other is to feed the data into the user's own workflows.

The description ends with a claim about how the pieces combine. In the listing's words, "Claude cross-references registration, attendance, and session activity in a single conversation, turning raw event data into next steps for marketing and sales." Three sets of records are named in that sentence: registration, attendance and session activity. The stated result is a set of next steps, and the two functions named as the ones those steps serve are marketing and sales.